**I operate the deployment. Can I register just our hostname for the Keycloak realm?**

*We run self-hosted Claude Managed Agents, and several MCP servers live under `https://mcp.example.com`. One entry for the host would be less to maintain.*

List the full URL of a single MCP server for the realm, and make sure that no other server sits under that URL's path. A bare hostname with several servers beneath it breaks both conditions. An entry like `https://mcp.example.com/tickets` qualifies only if no other server is hosted below it, for example at `https://mcp.example.com/tickets/archive`.

Keycloak doesn't check `resource` in workload authorization grants, so each realm serves one deployment's agents and one MCP server with one tenant. Your other servers each need a realm of their own.